**Q: How can my lead agent tell which of its background helpers are still working and which have died?**

Give it the custom `get_status` tool from the async subagents pattern in the Claude Cookbook's async multi-agent orchestration recipe, which uses the Anthropic Python SDK. The tool takes no input. Its handler reads `hub.status`, the dict of agent states on the shared message hub, and returns one `name: status` line per helper:

```python
{
    "name": "get_status",
    "description": "Status of every helper (active / idling / done / crashed).",
    "input_schema": {"type": "object", "properties": {}},
}

async def _status(block):
    return "\n".join(f"{n}: {s}" for n, s in hub.status.items() if n != "lead") or "(none)"
```

A helper shows up as active, idling, done or crashed. The lead's own entry is filtered out, and when no helpers exist the tool result is the string "(none)".